Olu is the triage rotation's developer this week, and a reopened bug has to be marked as unresolved and handed to the payments group. According to the `sentry-api` skill reference in Anthropic's claude-tag-plugins repository, a Sentry issue is updated with `PUT /api/0/organizations/{org}/issues/{issue_id}/`, where `{issue_id}` is the issue's numeric ID.

The body can set `status` to `resolved`, `resolvedInNextRelease`, `unresolved` or `ignored`, and it can carry a `statusDetails` object. `assignedTo` takes either a user's email, written `user@x`, or `team:<team_id>`. Four booleans are also available: `hasSeen`, `isBookmarked`, `isSubscribed` and `isPublic`.

A team assignment uses a number, so Olu first looks up the numeric team id and then sends the update:

```
GET /api/0/organizations/{org}/teams/

PUT /api/0/organizations/{org}/issues/{issue_id}/
{"status":"unresolved","assignedTo":"team:<team_id>"}
```